During a design review for a board-game rules helper on Claude Platform on AWS, someone proposes running all inference in the United States and asks whether the price would change.

It would for Claude 4.6 and later models. On Claude Platform on AWS, inference geography is chosen with the `inference_geo` parameter, and the two settings are priced differently:

- `inference_geo: "global"` is the default and uses standard pricing.
- `inference_geo: "us"` applies a 1.1x pricing multiplier.

Usage that rates at $300 under the default would rate at $330 with `"us"`. Claude Platform on AWS invoices in Claude Consumption Units (CCUs) at $0.01 USD each, so with no discount the bill would show 33,000 CCU instead of 30,000. A team with no reason to restrict the location pays standard rates by staying on the default.